**One place for everything added to Claude (Enterprise)**

An Enterprise member who wants to see everything they have added to Claude has one place to look, and their own plugins appear at the top of the list. That place is called the Plugins page. Its availability on Claude Enterprise plans was announced by Anthropic in a Claude changelog entry dated December 7, 2026.